Akil — New York City, a plugin that brings NYC public records into Claude, has tools for boundaries and businesses. Its marketplace listing includes these six:

- `akil_boundary_facts`
- `akil_boundary_shape`
- `akil_boundary_activity_summary`
- `akil_business_licenses`
- `akil_business_location_context`
- `akil_alcohol_proximity_summary`

Like the rest of the plugin, they work within read-only access to public records.